Someone who wants to research and analyze stocks and options through Claude can find a plugin built for that job in the Claude marketplace. That plugin is Clear Street, and its listing sits at claude.com/marketplace/plugins/clearstreet, where it is described as a tool for stock and options research and analysis.